**Product spec: four chat controls and what each does to Claude's thinking history**

Our writing app calls the Claude API with thinking, so the history contains thinking blocks (Claude's reasoning from earlier answers), and it relies on prompt caching. Each control below touches one or both.

**1. "Try harder" button.** Implement it by appending per-message effort, or by adding guidance to the latest user message. Both keep the cached tools, system prompt and messages. Do not implement it by changing top-level effort, which can miss cached messages on every model. The damage can be wider on Claude Opus 5, Claude Sonnet 5, Claude Fable 5, Claude Mythos 5 and earlier models, where tools and system prompt can miss as well. On other models, such as Claude Opus 5.6, those two parts survive.

**2. "Quick reply" toggle that turns thinking off.** The interface must not promise that past reasoning stops costing anything. Blocks from earlier turns can remain in the context and be billed as input while thinking is off.

**3. Model picker.** Switching Claude models partway through a conversation can cause a thinking block to be dropped.

**4. "Edit my earlier message."** An edit to the history can drop a block too. Controls 3 and 4 are governed by the preserved thinking rules, which engineering needs to review before building either one. These drops are separate from a model's default stripping, so they can occur even on a model such as Claude Opus 5.6 that keeps thinking from all earlier turns.